An in-house lawyer has a history of a supplier contract's changes and wants to share it with colleagues, and later with the supplier. She wonders how carefully the document has to be handled. The amendment-history skill, part of the commercial-legal plugin in Anthropic's claude-for-legal repository, treats its output as inheriting the privilege and confidentiality status of the base agreement and amendments it reads. The reason is that those documents are often privileged or confidential in their own right and are typically used for privileged analysis. The skill tells Claude to prepend the work-product header from the `## Outputs` section of `~/.claude/plugins/config/claude-for-legal/commercial-legal/CLAUDE.md` to every output. The output is to be distributed only within the privilege circle and stored where privileged materials live. Before any external delivery, such as a copy for the supplier, the header must be stripped.